Two co-founders of a small biotech startup disagree about their first research plan. One wants every detail settled in advance, and the other wants to keep everything open. The Parameter Fixation Strategy, part of the scientific-problem-selection skill in Anthropic's Bio-Research plugin, sides with neither. Its core principle is "Fix one parameter; let the others float," where a parameter is a choice that defines the project, such as the system studied or the method used. The reasoning runs in both directions: fixing too many parameters makes a project brittle, and fixing too few causes paralysis. Because the skill holds that constraints engender creativity, its advice to the founders is to pick one constraint thoughtfully and leave the remaining choices free to change.